**Our system isn't deployed in Europe, but its outputs affect people there. I think ai-inventory would still count that as an "EU nexus". Is that correct?**

Yes. The ai-inventory skill in the ai-governance-legal plugin of Anthropic's claude-for-legal repository asks about three conditions when it fills in the EU nexus field. The system may be deployed in the EU/EEA, it may be offered to users in the EU/EEA, or it may be used to produce outputs that affect people in the EU/EEA. The skill states that EU AI Act analysis applies if any of these is true, so the third condition alone covers your case even without deployment there.